Nine tools, each prefixed with `jump_`, make up the Jump connector for Claude in the Claude marketplace. Five have meetings in their names: `jump_get_meeting_content`, `jump_list_meetings_beta`, `jump_search_meetings`, `jump_search_meeting_participants` and `jump_semantic_meeting_search`. Three refer to documents: `jump_get_document_content`, `jump_list_documents` and `jump_semantic_document_search`. The remaining one, `jump_search_jump_contact`, is named for contacts. Jump is an AI platform for advisors and financial professionals, and the connector reads from a user's Jump account without changing it.